# Editing exercise: adapt Claude Console allowlist instructions for claude.ai

A company has a Claude Platform organization and a Claude Enterprise organization, each with its own IP allowlist, a beta setting that restricts access to listed IP ranges. The internal instructions below are correct for Claude Platform.

> Open platform.claude.com/settings/security, the Security page of the Claude Console. Turn on **IP allowlist**. Click **Add entry** and enter the ranges. Select **Allow admins to access this settings page from any IP address**. Click **Save** and confirm, then allow up to 15 minutes.

**Task.** Mark what must change for Claude Enterprise.

**Answer.**

- *Location.* Use claude.ai/admin-settings/organization#ip-allowlist, which is **Organization and access** under **Organization settings**.
- *Add button.* It's called **Add IP range**.
- *Checkbox.* The label is **Allow owners to access this settings page from any IP address**. Anthropic recommends selecting it in either product, so the list can be fixed from anywhere. The price is that an attacker controlling an admin's or owner's session could change the allowlist remotely. Where the Compliance API is set up, the Activity Feed keeps a record of such changes.
- *Audience.* Address the instructions to owners and primary owners. Enterprise admins can't change the list, so a blocked teammate has to ask an owner or primary owner on a listed network to add their address.
- *Timing.* Keep the 15 minutes, and add that open connections, the Office add-ins, and Remote Tools can take longer to receive the change.

**What stays.** The toggle is named **IP allowlist** in both products, and flipping it has no effect before **Save** and the confirmation.